A travel planner for iPad asks Claude for a city and a number of days, then picks the values out of the prose with hand-written string matching. The parser breaks whenever the phrasing shifts. Claude for Foundation Models, the beta Swift package for Apple's Foundation Models framework on the OS 27 betas, can hand back a typed Swift value instead. The developer marks a type with `@Generable`, describes its fields with `@Guide(description:)`, and names the type in `generating:`.

```swift
@Generable
struct Trip {
  @Guide(description: "Destination city") var destination: String
  @Guide(description: "Length in days") var days: Int
}

let response = try await session.respond(to: "Plan a trip to Tokyo.", generating: Trip.self)
print(response.content.destination)
```

The value comes back through structured outputs, so `response.content` is a `Trip` whose fields are read directly. The chosen model's capabilities must include structured output, which holds for every model constant compiled into the package.